Nothing arrives. A developer at a ski resort's lift-pass shop has told the hosted help desk to notify her Claude-based routing service about tickets, yet the service never receives a request. It listens at an address that only machines on the resort's internal network can reach.

Her design is push-based integration: the support ticket system triggers your code by sending a webhook event to your routing service, and the service classifies the ticket's intent and routes it. This approach comes with a requirement, which is that the routing service must expose a public endpoint. An internal-only address doesn't meet it.

She can expose a public endpoint and have the help desk send its webhook events there, keeping the more web-scalable design. The alternative is pull-based integration, where her code fetches the latest tickets on a schedule, if the help desk's APIs support it.